**Q: If I keep an API key in my Claude Tag self-hosted Agent Proxy's secrets file, Anthropic can never see it, right?**

That holds with two exceptions. A secret from the secrets file, or a Google Cloud ID token that the proxy creates, isn't sent to Anthropic unless one of these happens:

- The entry's `allowed_hosts` includes an Anthropic host.
- A response hands the value to the Claude Tag session.

The second case is easy to overlook. A service you call can repeat the secret in its response, and a call made with the proxy's cloud identity can return it. Once the session reads the value, it can reach Anthropic, for example as part of the session's transcript.